The `cocounsel-legal:deep-research` skill in the CoCounsel Legal plugin sets two jurisdictional limits on Westlaw Deep Research. It is not for foreign or non-U.S. law; for that, the skill suggests a country-specific version of Westlaw, such as Westlaw UK or Westlaw Canada, or Westlaw International. It is also not for comparisons across more than three jurisdictions, for which it suggests AI Jurisdictional Surveys on Westlaw.